Video in a Zoom Video SDK web app should be rendered in response to events, and this holds for every framework, according to the framework-integrations guide in the partner-built Zoom plugin from Anthropic's knowledge-work-plugins repository. The app attaches a listener to the SDK client and reads two values from each event, an `action` and a `userId`. The event it listens for is `peer-video-state-change`, registered as `client.on('peer-video-state-change', async ({ action, userId }) => { ... })`.